Dozens of products are running low on the same morning, and an operations planner wants a fixed order in which an agent should deal with them.

The reorder-policy skill in Anthropic's StockPilot workshop (Code with Claude 2026) ranks at-risk SKUs in five tiers. Stockouts, meaning `on_hand = 0` at any warehouse, always come first. Second are SKUs that will stock out before a purchase order arrives (`days_of_cover < lead_time_days`), which are to be expedited or transferred. Third are high-velocity items, the top-100 sellers below their reorder point. Fourth is routine replenishment, everything else below reorder point. Fifth are SKUs trending toward reorder, which Claude is told to note only, taking no action. Within a tier, items are sorted by days of cover (stock divided by average daily sales) in ascending order, so the one that will run out soonest is handled first.